Seven levels describe how good a connection is in the Zoom Meeting SDK for Windows. In declared order they are `Conn_Quality_Unknown`, `Conn_Quality_Very_Bad`, `Conn_Quality_Bad`, `Conn_Quality_Not_Good`, `Conn_Quality_Normal`, `Conn_Quality_Good` and `Conn_Quality_Excellent`. Whether an app asks about video, audio or screen sharing, the answer comes back as one of these, because all quality methods share one return type. According to the Zoom plugin's Service Quality Monitoring example, that type is the `ConnectionQuality` enum.

```cpp
ConnectionQuality sentQuality = meetingService->GetVideoConnQuality(true);
```